**One of the five events I sent at session creation was invalid. I figured the other four went through, so now I'm hunting for a half-built session to clean up. How do I find it?**

There is no such session to find. Claude Managed Agents validates a session's `initial_events`, the events supplied in the create request, on an all-or-nothing basis. If any single event fails, the entire request is rejected and no session is created, however valid the remaining events were. Your four good events were therefore not applied anywhere. Correct or remove the failing event and send the create request again with the complete list, including the four that were fine the first time.